**Is this GKE cluster new enough for Managed Agents sandboxes?**

Three answers are possible when you compare a cluster's version with the needs of self-hosted Claude Managed Agents. Below 1.35.2-gke.1269000, the cluster is too old for the sandbox controller. From that version up to, but not including, 1.36.3-gke.1767000, the install works but uses the `v1alpha1` API, so an automatic GKE upgrade can break its sandboxes. At 1.36.3-gke.1767000 or later, the cluster is in the range recommended for new installs of the latest release, so upgrade first if you can. All these limits come from GKE's Agent Sandbox add-on.